An overhead of 974 input tokens applies when Claude 4.7 or a later model, or Claude Mythos Preview, is given file viewing and editing ability through the Messages API. On Claude 4.6 and earlier models the figure is lower, at 745 input tokens. Both numbers are the additional token cost of the text editor tool in its `text_editor_20250728` version, and they come on top of a request's base tokens. Moving from Claude 4.6 to Claude 4.7 raises that overhead from 745 to 974.